Moving PHP code from Claude Opus 5 to Claude Opus 5.5, Claude Opus 5.6 or Claude Sonnet 5.6 changes the default effort from `high` to `medium` when the request sets none. On those three models, a developer who wants deeper or shallower thinking cannot use a token budget for it and adjusts effort instead. The Anthropic PHP SDK takes the effort setting through the `outputConfig:` argument.